A nonprofit's finance director hears that a colleague plans to share one access token with several volunteers so they can use an agent from claude.ai. She asks what those volunteers could do with it and who would pay.

The colleague is deploying the TypeScript MCP server for Claude Managed Agents (`managed-agents/mcp-server-typescript` in anthropics/claude-quickstarts). Its README warns that the HTTP server's bearer token lets its holder list, read and run **every agent in the workspace** that the server's Anthropic credentials belong to. The bill goes to those credentials.

Two settings narrow that reach, and both appear in `.env.example`. `ALLOWED_AGENT_IDS` is a comma-separated list of the agent IDs the server may use, to be set before deploying. `ALLOWED_HOSTS` is the public hostname clients will use. The quickstart's `skill.md` covers the rest under "What the token can reach".